**The `{"type": "advisor"}` roster entry**

In Claude Managed Agents, an entry of this type in an agent's multiagent roster gives a session an advisor:

```json
{"type": "advisor"}
```

The entry also names the `model` to consult, which has to be at least as capable as the model that the agent itself runs on. The session's primary thread is the one that consults it, and it can do so in the middle of a turn to get strategic guidance. Advisors became available on August 7, 2026.